**Briefing: questions that smb-onboard limits or defers**

The smb-onboard skill in Anthropic's Small Business plugin stores an owner profile under the heading `## Business context`. Its checklist restricts when Claude may ask the owner for several of the profile's values.

*The locale question.* Claude is to ask "Which country is the business in, and what currency do you invoice in?" as a single interview question. It applies when neither an accounting ledger nor a storefront is connected, or when the connected record is missing a field. A country's common convention may serve as the financial year end, but only once the owner has confirmed it.

*Older profiles.* Some profiles were written before the Country, Currency and Financial year end fields existed. When an owner returns and the block lacks one of those lines, a connected ledger is the first place to look. Without a ledger, Claude asks the one locale question. The update touches those three fields only, and the owner is not interviewed again.

*Output destinations.* The Output preference field takes one of six values: "visual artifacts", which is the default, "docx", "md", "notion", "canva" or "best for skill". Two of these values bring a follow-up question, and each follow-up is asked once.

- With "notion", the Notion destination field records the parent page or database that the owner names for skill output. The question comes the first time a skill needs it.
- With "canva", the Canva brand kit field records the name and id of the kit that the owner chose, or "none". The question comes at Step 4 of the brand-style skill or the first time a skill needs it.